List Workspace Rate Limits on Claude Platform on AWS returns a workspace's rate limits, and the complete curl request looks like this:

```bash
curl https://aws-external-anthropic.$AWS_REGION.api.aws/v1/organizations/workspaces/$WORKSPACE_ID/rate_limits \
    -H 'anthropic-version: 2026-10-21' \
    --aws-sigv4 "aws:amz:$AWS_REGION:aws-external-anthropic" \
    --user "$AWS_ACCESS_KEY_ID:$AWS_SECRET_ACCESS_KEY" \
    -H "x-amz-security-token: $AWS_SESSION_TOKEN" \
    -H "anthropic-workspace-id: $ANTHROPIC_AWS_WORKSPACE_ID"
```

It combines a regional host, the version header, AWS SigV4 signing with an access key pair, the session token header and the `anthropic-workspace-id` header. No Anthropic API key appears in it.